**Q: We auto-generate one Claude tool per backend endpoint and have reached 300. The plan was to flag all of them strict in a single call to Claude Sonnet 5.6. Any ceiling I'd hit?**

Yes, 300 is over it. A request to Claude Sonnet 5.6 or Claude Opus 5.6 can have up to 256 strict tools. A strict tool is one marked `strict: true`, the structured outputs setting that holds Claude's tool inputs to the tool's schema.

Bring the number of strict tools in each request down to 256 or fewer, for example by sending only the endpoints relevant to the task. Since your schemas are generated, also check them for keywords outside JSON Schema, such as `nullable`, which return a 400 on these two models.